**Practice set: predict which thinking survives**

These exercises use a Claude API conversation with `claude-sonnet-5-6`, a model with preserved thinking. The conversation has `system`, `tools` and three turns, each with a thinking block (T1, T2, T3). Each block's reasoning concerns exactly what preceded it: `system`, `tools` and every earlier message. That content is the block's *prefix*, and the prefix check compares it when the blocks are sent back. For each edit, decide which blocks stay valid.

**1. You fix a typo in turn 2's message, then send message 4.**
T1 stays valid because it came before the edit. T2 and T3 become invalid. The thinking that Claude produces for message 4 is valid.

**2. The user switches the app to "editor mode", and your code regenerates `system`.**
T1, T2 and T3 all become invalid, since `system` belongs to every prefix. Code that rebuilds the system prompt around a mode, the date or instruction files should leave `system` alone. Your own new instructions go in a `role: "system"` entry appended to `messages`, and new values are stated in the newest turn. Text that other people can edit is an exception and is handled differently.

**3. You reword one tool's description.**
All three blocks become invalid again. Adding a tool, removing one, or gaining tools when an MCP server connects changes `tools` in the same way. Keep `tools` fixed, and add or remove tools in a system message.

**4. You add the update as message 4 and touch nothing else.**
T1, T2 and T3 remain valid, and so does the new thinking.

The rule behind all four answers is that a change invalidates only thinking that already follows it. Earlier thinking and later-produced thinking are unaffected.